`--permission-prompts none`, the Claude Code flag for unattended `claude -p` runs, affects more than permission prompts. With it, Claude Code removes tools that need an answer, such as `AskUserQuestion`. An MCP (Model Context Protocol) elicitation request is cancelled unless an `Elicitation` hook answers it. Both cases are settled without asking the run's permission host, such as an Agent SDK app's `canUseTool` callback.